**Tripped Inference hooks breaker: wait it out or reset by hand?**

Either can work. The circuit breaker halts enforcement after sustained failures from your AI security server, and Claude Enterprise gives it two ways back.

For a manual reset, fix the server and turn **Enforce verdicts** on again.

For an automatic reset, Anthropic sends background test requests, and a valid verdict in reply, whether allow or deny, resets the breaker and resumes enforcement.

Waiting is an option only if nobody has touched the configuration. Changing any Inference hooks setting after the trip ends the background checks, and rotating the signing secret counts as such a change. From then on the breaker won't reset by itself, so use the manual route once the server is fixed.